`anthropic-cmek-client-us`, the application Anthropic uses for Claude's customer-managed encryption keys (CMEK) on Azure Key Vault, receives limited access. It asks for no Microsoft Graph permissions. The role you give it, **Key Vault Crypto Service Encryption User**, allows it to read the key's metadata and to use the key for wrapping and unwrapping other keys. In the Azure portal, make the assignment by opening the vault's **Keys**, opening the key, and using that key's **Access control (IAM)** tab. Don't assign it on the vault.